Section 10.1.4 of the FDA/NIH clinical protocol template, included in the clinical-trial-protocol skill of Anthropic's anthropics/healthcare repository, asks for four details about stored material. The protocol should specify where specimens or other data will be maintained if not at the clinical site, how long they will be stored, whether the site's Institutional Review Board (IRB) will review future studies, and how confidentiality will be protected in those studies. Its examples of protections are coding, bar-coding or de-identifying specimens and redacting identifying information from audio recording transcripts.